Noor is a data analyst who can write a little HTML and JavaScript but has never configured a bundler. She wants a small clickable panel from her MCP server to appear in Claude without learning a frontend toolchain first.

An MCP App, interactive UI that an MCP server renders inside a Claude conversation, can be ordinary markup plus one module script. That script imports `App`, the browser client of the MCP Apps SDK, as a prebuilt bundle from a CDN, so no bundler is needed:

```html
<script type="module">
  import { App } from "https://unpkg.com/@modelcontextprotocol/ext-apps@1.7.5/dist/src/app-with-deps.js";
</script>
```

If she changes the installed `@modelcontextprotocol/ext-apps` version, she must change the version in the `unpkg.com` URL to match. The UI resource's `csp` setting also has to list `https://unpkg.com` in `resourceDomains`, or the sandbox blocks the import. For production, the script should come from her own origin or be bundled into the HTML.